**Worked example: classifying operation actuals with data-consolidate's backflush check**

The data-consolidate skill in the Claude for Manufacturing plugin gives each row of operation actuals (hours booked and quantity completed per operation of a production work order) one of two values: `probable_standard`, when the hours look posted from the routing's standard, or `recorded`. The figures below, for part `PN-4471-B`, are illustrative.

*Operation 10.* The routing's run standard is 7.2 minutes per unit. One production work order booked 12.05 run hours for 100 units, or 0.1205 hours each. For this comparison only, the standard is restated as 0.12 hours. The two are about 0.4% apart, inside the 1% limit of the routing test, so the row is `probable_standard`.

*Operation 20.* The standard is 0.20 hours per unit. Two closed production work orders show 0.2500 and 0.2510 run hours per unit. Neither is near the routing. The second test, however, compares closed work orders for the same part and operation whenever there are two or more, and these two sit 0.4% apart, within its limit of about 1%. Both rows are `probable_standard`.

*Operation 30.* A single work order shows 0.18 run hours per unit against a standard of 0.15. It misses the routing by 20% and has no peer to match, so it stays `recorded`, the value for everything that is not flagged.

*Operation 40.* The export gives one lumped hours figure with no split between setup and run. Such a figure cannot be checked against a run standard. Claude leaves the row `recorded` and states the reason in `confidence_reason`.

For the flagged rows, `confidence_reason` holds the supporting figures: the work orders involved, the per-unit values and the percentage between them. On operation 20 that means both work orders, 0.2500 and 0.2510, and 0.4%.